`TextBlockParam`, `ContentBlockParam`, `ToolUseBlockParam`, `ToolResultBlockParam` and `CacheControlEphemeral` are non-beta types in the Anthropic Java SDK for the Claude API. The first four are content block types, and `CacheControlEphemeral` marks a block as cached. All five share the package `com.anthropic.models.messages`, the one used by the non-beta `client.messages()` path.

```java
import com.anthropic.models.messages.TextBlockParam;
import com.anthropic.models.messages.ContentBlockParam;
import com.anthropic.models.messages.ToolUseBlockParam;
import com.anthropic.models.messages.ToolResultBlockParam;
import com.anthropic.models.messages.CacheControlEphemeral;
```